Choosing between User OAuth and Server-to-Server OAuth is a decision to validate before implementing a Zoom integration, and every use-case should have its required scopes written down. These two credential checks belong to the General Skill 5-Minute Preflight Runbook (`skills/general/RUNBOOK.md`), which accompanies the `general` skill of the partner-built Zoom plugin for Claude in Anthropic's knowledge-work-plugins GitHub repository.